**Using GPLv3 software without passing copies to others**

A licensee who never enables another party to make or receive a copy of a GPL-covered work has not "conveyed" it. In that case no conditions apply to making, running or propagating the work, as long as the licensee's own license is still in force. Granting a sublicense is forbidden, and the stated reason is that section 10 removes the need for one. Both rules belong to section 2, Basic Permissions, of the GNU General Public License v3.0, the license that Anthropic's anthropics/skills repository lists for FFmpeg 7.0.2 in its third-party notices.